# Decision guide: choosing a UI framework approach for the Zoom Video SDK for Windows

The `video-sdk/windows` skill in the partner-built Zoom plugin for Claude states that custom video applications can be built on the Zoom Video SDK for Windows with either C++ or C#/.NET integration. The skill then assigns one approach to each of three Windows UI frameworks, so the framework an application uses determines the route.

**If the application is native C++ on Win32,** the skill's approach is "Direct SDK + Canvas API". The code uses the SDK directly, and this is the only one of the three routes that lists no wrapper.

**If the application is C# on WinForms,** the approach is a C++/CLI wrapper, a layer that exposes a native C++ library to .NET code, combined with raw data.

**If the application is C# on WPF,** the approach is again a C++/CLI wrapper, this time paired with BitmapSource.

Both .NET routes therefore depend on wrapper work, and the skill points to a guide for it. The guide is described as a complete 8-pattern guide for wrapping native C++ libraries, under the heading "Any Native Library → .NET", so it is not limited to Zoom's SDK. The skill's overview names seven patterns from it: void*, gcroot<T^>, Finalizer, Strings, Arrays, Threading and LockBits.

All three framework guides, numbered as options 1 (Win32), 2 (WinForms) and 3 (WPF), are sections of one file, `examples/dotnet-winforms/README.md`. The wrapper pattern guide is a further section of that same file.